**One scan, two outcomes across Claude models**

The same 1075×1520 page can yield coordinates that need conversion on one Claude model and coordinates that match the original file on another. Its cost of 2,145 visual tokens exceeds a budget of 1,568, which forces a reduction to 924×1307, but fits comfortably inside a budget of 4,784, where no resize occurs. On the Claude API, the smaller budget belongs to the standard tier and the larger to the high-resolution tier, so the result follows from the model's resolution tier.